**Setup checklist: Anthropic's Terraform provider for Claude Tag**

> checklist before first run?

For Claude Tag, Claude's settings in Slack, line up these three things:

1. The Claude Tag API prerequisites. That API is a beta and serves Claude Enterprise organizations only.
2. Anthropic's Terraform provider, installed, with `organization_id` in the provider block set to your Claude Enterprise organization's ID.
3. An Enterprise Admin API key exported as the `ANTHROPIC_API_KEY` environment variable, which is where the provider reads it.

Check the key's scopes too. It must have `read:claude_tag`, and it also needs `write:claude_tag` before it can apply changes.